**Relevant documentation in a law enforcement request to Anthropic**

Relevant documentation is the supporting legal paperwork that accompanies a law enforcement request for records sent to Anthropic. A subpoena and a warrant are examples of such documents. Anthropic asks that any relevant documentation be attached to the request, which a law enforcement agent authorized to gather evidence in connection with an official investigation submits by email along with the agency, contact and inquiry details.